Owen left his employer to start his own electrical business. He has a job management account and a profile on a site that sends him customers, but he has never connected one app to another and does not know where to begin.

Zapier for Home Services, a plugin in the Claude marketplace, includes a component for first-time configuration named `home-services-setup`. It sets up Zapier for a plumbing, HVAC, roofing, electrical, cleaning or landscaping business. Owen's trade is among them.

The setup makes two connections. The first is the system that holds the jobs, which can be Jobber, Housecall Pro, ServiceTitan or JobNimbus. The second is one lead source, meaning a service that new customer inquiries come from. The plugin's listing names Yelp, Angi, Thumbtack, CallRail and Facebook Lead Ads as places it takes leads from. Owen would connect his Jobber account plus Thumbtack as his one lead source.